**I thought Inference hooks only checked prompts. Why would a denial record have an `event` field?**

Prompts are one of three things your Inference hooks endpoint can deny. In the Compliance API feed (`GET /v1/compliance/activities`), the `event` field of an `inference_hooks_request_denied` activity names the hook event that was denied, using the same value the endpoint received as `type`. `"prompt"` is the request's prompt, inspected before the model ran. `"tool_call"` covers the tool calls in a model response, inspected before any of them ran. `"file"` is an uploaded file, inspected before it was stored. The field is optional, and when it is absent you should treat the denial as `"prompt"`.